**Picking a cloud client for a Rust project that needs Managed Agents**

*We haven't chosen a cloud platform yet, and our Rust service will create agents and environments through Claude's Managed Agents. Does that requirement narrow the choice?*

It does. The Rust SDK (the `anthropic` crate) includes clients for cloud platforms, and only two of them have the Managed Agents methods: `platforms::aws` and `platforms::google_cloud`. The other cloud platform clients in the crate lack them. The methods in question are the beta ones under `client.beta()`, such as `client.beta().agents()` and `client.beta().environments()`. If your service must call those through a cloud platform's client, plan around the AWS or Google Cloud client.